**What changes between the "Your own CA" and "Your own server certificate" options**

Most certificate authority (CA) requirements for an MCP tunnel in Claude Enterprise are the same whichever certificate option you use. Two are not: the type of CA key, and how much validity the CA must have left.

*CA key.* **Your own CA** accepts ECDSA and nothing else, and the key can't have a passphrase. **Your own server certificate** is broader: the CA key may be ECDSA, or it may be RSA, provided that the RSA key is 2,048 bits or larger. An existing CA with a 4,096-bit RSA key therefore fits the key rule of the second option and is ruled out for the first.

*CA validity.* Both options need a CA that is within its validity period. **Your own CA** adds a margin: more than 90 days must remain. A CA with exactly 90 days left doesn't meet it. That margin is not part of **Your own server certificate**.

*Starting from nothing.* If you are creating a new CA, use ECDSA on P-384. Generated without a passphrase, such a key satisfies the key rule of either option.

*Server certificate.* A separate set of rules exists for the server certificate, and it applies only when you are the one who issues it. In that case you provide `tls.crt` for the certificate and `tls.key` for the key, both PEM-encoded. The passphrase ban therefore appears in two places: on the CA key under **Your own CA**, and on the `tls.key` of any server certificate that you issue.